**Codebase fit as a design rule for Claude evals**

Codebase fit is the rule that an eval for a Claude app adapts to the project it tests, and never the reverse. Under it, nobody is told to adopt an eval framework, restructure the repository, or express inputs in a particular schema. The runner is usually a plain Python script, but a CLI, a pytest suite or anything else that suits the stack serves as well.